**The 10,000-character threshold and 2,000-character preview**

A file path plus a preview of 2,000 characters is what stands in for very long output under a change made in Claude Code 2.1.89. The full text goes to disk once it exceeds 10,000 characters, where earlier versions had placed it straight into context. This rule applies to the output produced by Claude Code hooks.